On the morning a museum registrar needs everything about a loaned painting, the staff wiki happens to be down, while email and chat still work. She would like some answer now, along with an idea of what it might be missing.

The enterprise-search plugin in the anthropics/knowledge-work-plugins repository searches a company's connected tools from one query, and its search-strategy skill covers this case under fallback strategies. When a source is unavailable, the skill tells Claude to do three things: "Skip it, search remaining sources, note the gap". For the registrar, that means the wiki is left out, email and chat are still searched, and the reply mentions that the wiki could not be included. With the gap noted, she knows the results come from only part of her tools.